**`executor.shutdown(wait=False, cancel_futures=True)` is in my `finally`. That's enough to end my background tool work, isn't it?**

It is half of the pattern. Anthropic's Python loop for async tools on the Claude Messages API, where your application runs slow tool calls in the background and sends their results later, also shares a `threading.Event` with the workers and sets it first:

```python
stop = threading.Event()
executor = futures.ThreadPoolExecutor()

try:
    run_loop()  # the request loop
finally:
    stop.set()
    executor.shutdown(wait=False, cancel_futures=True)
```

The shutdown works only if your tools cooperate. Every slow tool has to stop when `stop` is set, and that includes any child processes it started. Give each tool its own time limit as well, so that every call ends. The API measures no timeout for this work.